Each time a developer restarts the self-hosted Claude Managed Agents server behind her property-management assistant, yesterday's data is gone.

The cause is `store.backend` (`CMA_STORE__BACKEND`), which chooses where the server keeps its data. Its default is `memory`, and a restart erases that. The other value is `postgres`:

```yaml
store:
  backend: postgres
```

Choosing `postgres` makes `store.database_url` (`CMA_STORE__DATABASE_URL`), the PostgreSQL connection string, mandatory; it has no default. The server API key `server.api_key` also becomes required unless `auth.refuse_server_api_key` is `true`, and the server won't start without `store.credentials_encryption_key` unless `store.allow_unencrypted_credentials` is `true`.

The remaining database settings, covering connection strings, the pool, polling, and encryption, apply only with `store.backend: postgres`.